Ten lines of string concatenation turn a folder of tenant repair tickets into a tidy web page. A developer wrote the script so that a landlord could skim test inputs for a Claude-powered maintenance-triage tool.

The `/claude-api build-eval` workflow rules out this kind of ad-hoc page for reviewing an eval's inputs, the examples that the app is run and graded on. Text from transcripts, tickets and logs is untrusted. Interpolating it into self-authored HTML is how a `<script>` in a support ticket ends up running in the reviewer's browser.

Two surfaces are safe. One is a markdown file. The other is the workflow's report builder, the one HTML surface for this content, which escapes, sanitizes and sandboxes case text and produces `report.html`. The developer drops the script and either writes the tickets to markdown or routes them through the report builder.